**Step one of creating a Claude Skill: core requirements**

"Understand the core requirements" is the first step in Anthropic's guide to creating Skills, the custom instructions that extend Claude for specific tasks. Before writing anything, the author clarifies what problem the skill solves by asking what specific task it accomplishes, what triggers should activate it, what success looks like, and what its edge cases or limitations are. The guide ranks "Extract financial data from PDFs and format as CSV" above "Help with my finance stuff" because the former names the input format, the operation and the expected output.